Scores for a Claude-powered city transit assistant climbed steadily on routes, accessibility and lost property. Fare questions stayed flat through several rewrites of the prompt. The team ruled out the grader, since they had validated the eval before starting and had seen no strange spikes since.

The hill-climbing workflow for Claude apps (`/claude-api hillclimb`) calls this pattern mid-run grader drift. The check before the loop proves the eval trustworthy at the start, yet a rubric can still be subtly wrong for one feature, or a canonical answer can go stale, such as an expected fare that no longer matches the current price. Neither problem shows up as an implausible jump in the score. The sign is a feature that won't move no matter what content is added.

For the fare questions, the next step is to reread their rubric and expected answers rather than add more prompt text.